Customers of a subscription app write in about confusing charges, and the automated replies jump straight to "update your card" without addressing the complaint. Marco, the finance operations lead, wants better instructions for those messages.

A starting point is the "billing" route in the routing example of the Claude Cookbook recipe "Basic workflows" (December 19, 2024). That Python sample classifies each ticket and passes it to a team-specific prompt. The billing prompt casts the model as a billing support specialist and sets these guidelines:

1. Always start with "Billing Support Response:"
2. First acknowledge the specific billing issue
3. Explain any charges or discrepancies clearly
4. List concrete next steps with timeline
5. End with payment options if relevant

Its tone line reads "Keep responses professional but friendly." For Marco, the order matters: acknowledgment comes first and payment options last, only when relevant. The recipe is demonstration code, not production code.